**I answered an MCP elicitation on Bedrock and my answer was echoed back in the response. That means it was accepted, right?**

Not necessarily. With Managed Agents on Amazon Bedrock (beta), the Send Events response (`POST /anthropic/v1/sessions/{session_id}/events`) includes a `BetaManagedAgentsBedrockUserMCPElicitationResponseEvent` for every answer you send to an `agent.mcp_elicitation` event, including answers the service did not apply. The service applies only the first answer, and on a session that accepts events, a repeated answer or one sent after the call has ended still gets a 200.

The session's event list is the reliable place to check, since it holds only the applied answer. Look in the session's list, not a child thread's, for an event carrying the same `mcp_elicitation_id`.